Skiers ask a resort's app which lifts are open, and Claude answers by calling a status function. The developer has wrapped every tool in a handler that builds a failure message by hand, fearing that one exception will end the conversation.

The tool runner, a beta helper in the Claude SDKs that executes tools and manages the request cycle, already covers this case. It catches an exception thrown by a tool and, by default, sends the failure back as a tool result marked `is_error: true`, so Claude can respond appropriately.

That result is brief. It carries the exception's message, and in the Python SDK the exception's type as well. The full stack trace is not included. If the lift-status function raises "feed offline", that message is what reaches Claude, with no file names or line numbers from the trace.